The Anthropic Terraform provider is declared inside a `required_providers` block, which is itself nested in the `terraform` block. In the getting-started configuration of the provider's README, the entry is called `anthropic` and has two arguments: `source`, set to `"anthropics/anthropic"`, and `version`, set to `"~> 0.5.1"`.

```hcl
terraform {
  required_providers {
    anthropic = {
      source  = "anthropics/anthropic"
      version = "~> 0.5.1"
    }
  }
}
```